**Q: Contracts coming up for renewal. Can Claude's PandaDoc plugin flag them?**

Yes, with the `pandadoc-renewal-radar` skill. According to the PandaDoc plugin's listing in the Claude marketplace, it produces a digest of signed contracts that are approaching renewal or expiry. The digest shows the counterparty, the value and the days remaining. To build it, the skill reads extracted renewal fields, which include the renewal action deadline, term lengths and renewal type. Both outcomes are in scope, so a contract nearing expiry belongs in the digest as well as one nearing its renewal.